The prototype worked on every sample file: a Python script pulled text out of lease PDFs with `pypdf`, cleaned it and sent it to Claude through the Claude API for a summary. Then a real estate brokerage became the first customer and uploaded a folder that mixed PDFs with Word documents and plain text files. The extraction step failed on everything that was not a PDF.

Legal documents in the real world might arrive in a variety of formats, such as PDFs, Word documents and text files. In this design the data extraction pipeline is the stage that turns each file into text for Claude to process, so it has to convert every format the product expects to receive.

Before deploying to production, the developer should list the file types customers will send and confirm that the pipeline converts each one, Word and text files included.